`model_context_window_exceeded` is the `stop_reason` that the Claude API returns when generation reaches the limit of the context window. It can occur because the API accepts a request in which input plus `max_tokens` is larger than the window. Generation proceeds and stops if it hits the limit. To learn the size of a conversation ahead of time, a developer can use token counting, which measures it before it is sent.